Each kind of content block keeps its data in different attributes of the Anthropic Python SDK object: thinking in `block.thinking`, a tool call in `block.name` and `block.input`, and prose in `block.text`. Consider a `client.beta.messages.create` call with `model="claude-sonnet-4-6"`, `max_tokens=16000`, `thinking={"type": "enabled", "budget_tokens": 10000}`, the tools `calculator` and `database_query`, and `betas=["interleaved-thinking-2025-05-14"]`. That beta enables thinking between tool calls in manual mode and is deprecated on Claude Sonnet 4.6. A `match block.type` statement picks the right attributes:

```python
for block in response.content:
    match block.type:
        case "tool_use":
            print(block.name, block.input)
        case "thinking":
            print(block.thinking)
        case "text":
            print(block.text)
```